**Q: I'm new to Cowork. I asked Claude to read a web page and it told me web fetch isn't available. A coworker said it normally keeps trying. Who's right?**

Your coworker is describing the older behavior. Before Claude Desktop v1.44121.1, when web fetch wasn't available for an organization, Claude in Cowork retried and then reported failed fetches. That release, dated 2026-09-02, changed the handling: Claude now says that web fetch isn't available instead of retrying.

The message you saw fits the newer behavior. It tells you directly that web fetch isn't available for your organization, where an earlier version would have given you reports of failed fetches.